**Building a helper that drops invalid thinking per conversation (Python SDK)**

Models with preserved thinking, such as Claude Opus 5.6, tie each thinking block to the `system`, `tools` and messages before it. If those change, the block fails the Claude API's prefix check. This helper lets a flagged conversation continue by having the API discard the failing blocks.

```python
def send(client, messages, recovering):
    thinking = {"type": "adaptive"}
    if recovering:
        thinking["block_binding"] = {"prefix_mismatch_behavior": "drop_block"}

    response = client.beta.messages.create(
        model="claude-opus-5-6",
        max_tokens=16000,
        thinking=thinking,
        messages=messages,
        betas=["thinking-binding-controls-2026-08-01"],
    )
    count = len(response.input_transformations or [])
    return response, count
```

1. **Call the beta client and pass the header.** `thinking-binding-controls-2026-08-01` is what adds both `thinking.block_binding.prefix_mismatch_behavior` to the request and `input_transformations` to the response.
2. **Store `recovering` with the conversation.** Set it after that conversation's first prefix check 400 error and pass it on every later call. The API applies the setting to one request only, and failed blocks remain invalid each time they're resent while the change is in place. Don't set it on all conversations to hide errors.
3. **Keep thinking on when the setting is present.** The helper fixes the type at `"adaptive"`. If you extend it to turn thinking off with `"disabled"` or `"between_tools"`, omit the setting, because that pairing is a 400 error on every model.
4. **Read `count` in context.** A smoke test that sends one opening user message with `recovering=True` returns 0. That's expected, since a first turn sends back no thinking, and it says nothing about whether blocks get dropped later.

Dropped blocks aren't billed, though dropping can cost more.